**Q: Why are there two client classes under `Anthropic\Bedrock` in the PHP SDK? Is one a duplicate?**

They serve two different Amazon Bedrock integrations, and the Anthropic PHP SDK gives each its own class:

| Bedrock integration | PHP class |
|---|---|
| `bedrock-mantle` | `Anthropic\Bedrock\MantleClient` |
| `bedrock-runtime` | `Anthropic\Bedrock\Client` |

The `bedrock-runtime` client is the one for Bedrock's `InvokeModel` API. To choose, find out which of the two your application uses to reach Claude. An application on `InvokeModel` needs `Anthropic\Bedrock\Client`, and an application on `bedrock-mantle` needs `MantleClient`. Anthropic also publishes a separate setup guide with code examples for each one.